Terminal or local viewer: a developer following a Claude Managed Agents session live can pick either from one command. In the terminal, the developer can send messages and answer pending tool calls with an allow or a deny. With the `--web` flag, the session opens instead in the Claude Console's session viewer, served locally. The command arrived on September 10, 2026 in version 1.32.0 of the `ant` CLI:

```
ant beta:sessions connect
```